**Q: Order of operations for EFS storage on AWS? And is it one template or several?**

For customer-owned storage in Enterprise Frontier Safeguards (EFS, beta), start with your AWS organization's policies. That first step is conditional: you need it only when a resource control policy (RCP) denies AWS STS actions to principals outside your organization. Step two is creating the bucket and its KMS key.

In total, three things have to exist in your AWS account: the bucket, a KMS key, and the IAM roles through which Anthropic reaches the bucket. If you use CloudFormation or Terraform, a single file creates all three. If you prefer your own tooling, you create each of them yourself.